Two commands in Claude's Regulatory Legal plugin, `/regulatory-legal:gaps` and `/regulatory-legal:comments`, rest on one common tracking framework. That framework takes in gaps from `policy-diff` and keeps a record of which policy gaps are still open and where their remediation stands. It covers both gap tracking and comment tracking, and it ships in the plugin as a reference skill named `gap-surfacer`.